# Code review: updating Claude Code hooks and session tooling

A pull request updates a team's Claude Code hooks and tooling for versions 2.1.212 (July 17, 2026) and 2.1.214 (July 18, 2026). The reviewer's comments follow.

**Hook `if:` path pattern**

```diff
- migrations/**
+ **/migrations/**
```

Approved. The hook is meant to fire for every `migrations` folder in the repository. Version 2.1.214 narrowed single-segment `dir/**` patterns in hook `if:` conditions to `<cwd>/dir` only, so the old line would miss nested folders. The matching `deny` rule needs no edit, because `deny` and `ask` permission rules kept their any-depth match.

**SessionStart source check**

```diff
- "resume"
+ "resume", "fork"
```

Approved. This list names the sources for which the script runs its setup. A session that begins as a fork was reported as `"resume"` until 2.1.214 changed the source to `"fork"`, so both values are needed to keep covering forks.

**Custom agent rows**

Suggestion: the `subagentStatusLine` payload, which feeds custom agent rows, gained reasoning effort in 2.1.214. The row can show both model and effort. That release also added an ISO `modified` timestamp to memory file frontmatter, so the script that parses memory files should expect the field.

**Task tool `mode`**

Change requested. The tooling still passes `mode` to the Task tool. Version 2.1.212 deprecated the parameter and it is ignored. Subagents take on the parent session's permission mode by default, so remove it.

**Model switching**

The comment claiming that `set_model` waits for the next turn is outdated. In 2.1.212, headless and SDK sessions began applying that control request mid-turn, and the next model round-trip uses the new model.